To see only errors from the Anthropic TypeScript SDK, you need a level one step quieter than the default. The default, `'warn'`, shows warnings along with errors, and the full order from most to least verbose runs `'debug'`, `'info'`, `'warn'`, `'error'`, `'off'`.

```typescript
const client = new Anthropic({ logLevel: "error" });
```

You can also choose the level outside the code, through the `ANTHROPIC_LOG` environment variable. A `logLevel` value passed to the client wins over that variable. Deprecation warnings can still appear at any level.